Reading a commerce agent's growing conversation history from cache on every round, long search responses included, depends on where the cache breakpoints sit. Only a limited number are allowed per request, so the newest one is rolled forward to the end of each user turn. A related practice covers skills: delivering a skill as a tool result, in place of adding it to the system prompt, puts its body in the conversation prefix, where it is cached along with the rest. Anthropic's commerce agents guide presents these as its two caching implementation details.